**Q: How does Zoom Component View work at a high level? Callbacks or promises?**

Promises. Zoom Meeting SDK Web Component View has a Promise-based API that you use with async/await. You begin by creating a client instance, which renders embeddable meeting components inside a specific container element on your page:

```javascript
const client = ZoomMtgEmbedded.createClient();
```

Events are handled through `on()` to subscribe and `off()` to unsubscribe. The UI can be embedded in any container. The Component View skill in the partner-built Zoom plugin, part of Anthropic's knowledge-work-plugins repository, says this approach is best for custom layouts and for React, Vue or Angular apps.